**Q: As a clinical professor, can I have the legal-clinic plugin look through communication logs and flag trouble? What does it look for?**

Use the `--patterns` mode of /client-comms-log in Anthropic's legal-clinic plugin. It scans a log for five concerns. One is unanswered communications, where a client called or emailed without a response entry. Another is missed follow-up, meaning an action item with a due date and no later entry resolving it. It checks language or accommodation issues, asking whether outgoing communications to a non-English-speaking client were in that client's language. It watches for escalation, with client tone shifting toward frustration or distress across entries. Last, it flags gaps, which are long stretches without contact on an active case. The skill calls this a supervision tool: professors running it across their cases see which students might need support.